**Careful steps, limited overall scope**

Some agent jobs call for thorough reasoning at every decision yet a bounded amount of work overall, such as a security audit run with Claude Opus 5.6 under a predictable per-task cost. These are two separate dials in the Claude Messages API, and they can be used together. How deeply each step is reasoned through is governed by the effort parameter. How much work the whole agentic loop takes on is governed by a task budget, the beta advisory token allowance set in `output_config.task_budget` with the `task-budgets-2026-03-13` header. Effort is depth; the budget is breadth.